Priya teaches an evening data course and reruns the same notebook before every class. She wants each run to start from an empty MongoDB collection, without records left over from last week's demo of a Claude chatbot.

The Claude Cookbook tutorial "How to build a RAG system using Claude and MongoDB" (published March 6, 2024) does this in Python with PyMongo, the Python toolkit for MongoDB. RAG means retrieval-augmented generation: fetching stored records and giving them to Claude as context. Just before loading data, the tutorial clears the collection:

```python
db = mongo_client["tech_news"]
collection = db["hacker_noon_tech_news"]
collection.delete_many({})
```

This call deletes every existing record in the collection. In the tutorial's own recorded run, the result showed 228012 records removed. Priya should confirm that `collection` points at her demo data and holds nothing she wants to keep before she runs it.